After tallying every matching entry in a wallet's history, a finance manager finds that the previewed number for his new rule is smaller than his own total.

The gap comes from what TRES Finance's `subTransactionRollupRulePreview` query counts. The tres-rollup-review skill in the TRES Finance plugin for Claude Code uses this query to measure a rollup rule, and its count is what the rule would actually roll up on its next run, not raw all-time matches. The engine passes the date window through its own eligibility logic, which excludes the current incomplete period and the unsynced/buffer tail. Sub-transactions that have already been rolled up are excluded as well. The manager's hand count included entries from those groups, while the preview reports only those the next run would claim.